Ingrid runs the platform team for forty engineers who write code with Claude. Each team has written instructions asking Claude to run tests and leave test files alone, and her director asks whether she can guarantee that both always happen.

Claude Academy's AI-native SDLC playbook names two controls that are enforced in Claude's feedback loop, the practice of having Claude verify its own work. One is verification before a task is reported done. The other is the block on the agent editing test files during a fix.

Where an organization wants these guaranteed, both are implemented as hooks. Ingrid's answer to her director is therefore two hooks: one requiring verification before completion is reported, and one blocking edits to test files while Claude works on a fix.